After her company paid for an acquisition with shares and took on equipment through a lease, a finance manager wonders how deals that moved no money should be reported. She also has to decide where to show what the company paid in interest and tax. The GAAP notes on the cash flow statement (ASC 230 / IAS 7) in the financial-statements skill, from Anthropic's knowledge-work-plugins finance plugin, cover both questions. Non-cash investing and financing activities are disclosed separately, and the skill's two examples match hers: assets acquired under leases and stock issued for acquisitions. Interest paid and income taxes paid must be disclosed, with a choice of location: on the face of the statement or in the notes. The skill does not provide financial advice, so a qualified professional should review her presentation.